Every Monday, Beatriz, a data engineer, opens a fresh Claude Code session for a heavy pipeline cleanup and immediately types a slash command so that Claude will plan multi-agent runs by itself. She would rather begin that way from her shell.

A launch flag handles it:

```text
claude --effort ultracode
```

The session starts with ultracode already on. Ultracode is the Claude Code setting under which Claude plans a dynamic workflow, a script orchestrating many subagents, for each substantive task. The flag has a second effect she should know about: it also sets the effort level to `xhigh`. Typing `/effort ultracode` inside a session differs here, since from v2.1.284 on it applies ultracode at whichever effort level the session is running. When routine work resumes, `/effort ultracode off` turns it off.